**I'd heard that the Claude API hands a refused request to another model automatically. Mine just ends with a refusal. Is something misconfigured?**

Nothing is broken. Refusal fallbacks, the feature that lets another model serve a declined request, are opt-in on the Claude API. Without them, a refused request simply stops, and the response has `StopReason` set to `"refusal"`.

To opt in from the Anthropic C# SDK, use the beta server-side fallback on a `client.Beta.Messages` call by adding these two properties to the request:

```csharp
Fallbacks = new Default(),
Betas = ["server-side-fallback-2026-07-01"],
```

This server-side option is documented only for the Claude API and Claude Models on Google Cloud (Anthropic managed). Even with it enabled, only declines in categories with a recommended fallback model are re-served.